Before tagging a back catalogue of podcast transcripts, an engineer sketches the plan: old episodes processed in bulk, new ones shown live in an editor, request sizes measured beforehand, and harder episodes given room for reasoning. The worry is that forcing a fixed JSON shape will rule some of this out.

It rules out none of it. Structured outputs in the Claude API hold a reply to a JSON schema through `output_config.format`, on supported models such as Claude Haiku 4.5 and Claude Opus 5.6. They work with:

- the Batches API, for the back catalogue;
- streaming, for the live editor;
- token counting, for sizing requests;
- extended thinking, for the difficult episodes.

The combinations to avoid are citations, which return a 400 error with structured outputs, and message prefilling.